An invoice-extraction service asks Claude to reason about messy scanned bills. To steer the output format, the developer ends each request with the first few characters of the assistant's reply already written. Requests succeed, but the reasoning has vanished and the logs show no failure.

The service uses extended thinking on the Claude API, the mode that sets a fixed budget with `budget_tokens`. It has a rule about the assistant turn in progress: if that turn doesn't start with a thinking block, the API serves the request with thinking off and returns no error.

Text written in advance at the end of a request is a prefill, and it's one of the two causes, so the developer's formatting trick explains the symptom. The other cause is code that drops the thinking block during a tool loop.